**Pin the role, then pin the account**

Tight federation between an AWS workload and the Claude API has two goals: shutting out other roles in the account, and having a second check in case the role pattern is misconfigured. For the first, a Workload Identity Federation rule lists the complete ARN, `arn:aws:iam::<account>:role/<role-name>`, in `subject_prefix` and omits any trailing `*`. For the second, it tests the account ID, found in the `aws_account` field of the token's `https://sts.amazonaws.com/` claim, by means of a CEL `condition`.